A team building a customer-support bot has noticed that every deploy, and in fact every incoming ticket, creates a fresh copy of their assistant's configuration. Hundreds of unused copies have piled up, and nobody can tell which prompt a given conversation ran on.

Claude Managed Agents (beta) separates the two jobs involved. An agent is a persisted config holding the model, system prompt, tools, MCP servers and skills, and creating it is the required first step. The team calls `POST /v1/agents` once, stores `agent.id` and `agent.version`, and then calls `POST /v1/sessions` for each run.

When the prompt needs changing, they update the existing agent with `POST /v1/agents/{id}`. An update that changes the agent produces a new immutable version. Running sessions keep the version they were pinned to, new sessions get the latest, and the team can roll back if a change regresses.